**Q: We're on Claude Enterprise and curious about bringing our own AWS key. Could we switch it on for a week, see how people like it, and roll back?**

There is no rollback. On Claude Enterprise, adding a customer-managed encryption key (CMEK) is permanent: you can't remove the key from the organization, and you can't replace it with another. The effect also reaches everyone, because adding the key turns off or alters some features for every user in the organization. For a trial, use a separate organization. Before adding a key to your main one, learn which features turn off or change, and tell your users about those changes once the key is in place. An Enterprise organization can add only one key.